Hard-coding the limits of each Claude model into a tool means copying them in by hand. A developer whose code handles both legacy Claude Opus 5 and current Claude Opus 5.6 can have the program ask for each model's limits and capabilities instead. Claude Platform supports that kind of programmatic query through the Models API.